A telescope retailer's assistant pulls setup tips from its catalog, and a volunteer coder is writing the Go function that packages one tip for Claude. His draft treats all the inputs alike: a string for the link, a string for the heading, a string for the tip, and `true` for citing.

Only half of that matches the Anthropic Go SDK. `anthropic.SearchResultBlockParam`, the struct for the Claude API's `search_result` block of retrieved text, takes plain strings for `Source` and `Title`. `Content` takes a `[]anthropic.TextBlockParam` slice, so the tip string goes in an element's `Text`. `Citations` takes an `anthropic.CitationsConfigParam` struct, which holds the on switch.

```go
func packTip(link, heading, tip string) *anthropic.SearchResultBlockParam {
    return &anthropic.SearchResultBlockParam{
        Source:    link,
        Title:     heading,
        Content:   []anthropic.TextBlockParam{{Text: tip}},
        Citations: anthropic.CitationsConfigParam{Enabled: anthropic.Bool(true)},
    }
}
```

The returned pointer suits the `OfSearchResult` variant of `anthropic.ContentBlockParamUnion`.